**Q: I hunt bug bounties solo on a Claude Max plan, no company behind me. Can I join the Cyber Verification Program, and could a friend I sometimes work with use my access?**

You can apply, but the access would be yours alone. Defense Access is the only tier of Anthropic's Cyber Verification Program (CVP) that individuals can apply for, because Red Team Access and Specialized Access are for organizations only. Defense Access is open to both organizations and individuals on Pro, Max, Ultra, Team, Enterprise, and the API, so a Max plan is eligible. The tier has no default limit on approved users. Individual access, however, covers only the person who was approved, so it would not extend to your friend.